Discount periods of 0.5, 1.5, 2.5, 3.5 and 4.5 in a discounted cash flow (DCF) model come from treating each year's cash as arriving halfway through that year. Each period becomes the exponent in `1 / (1 + WACC)^Period`, where WACC is the weighted average cost of capital, and the result is that year's discount factor. This timing rule is called the mid-year convention, and it is the one Claude is instructed to follow by the DCF Model Builder skill (`dcf-model`) in the model-builder plugin of anthropics/financial-services.